**Why the old cap plus a cent can still be rejected**

Nudging a paused session's limit just above its previous value often fails in Claude Managed Agents (beta). A session capped at `"50"` (50 cents) may have paused at `"53"`, so an update to `"51"` falls short of the consumed cost and gets a 400 error. Matching `"53"` is unsafe as well, since that number is rounded and the exact total might be a fraction higher. A `max_list_cost` of `"54"` or more clears it. The figure to build on is the session's reported `usage.list_cost`.